Medical coders and health information management professionals select and validate codes, while revenue cycle and billing teams check them before claim submission. Clinical Documentation Improvement (CDI) specialists identify non-specific codes, and healthcare IT and EHR integration teams build code validation logic. Medical auditors and compliance officers review coded records for accuracy, and healthcare data analysts and population health teams track diagnosis trends. These are the roles that Claude's ICD-10 connector is meant to serve.